**Why is my computer use tool result rejected when `tool_use_id` is correct?**

Check whether you included `toolset_name`. When Claude calls a member of the computer use or browser use toolset, such as `screenshot` or `navigate`, its `tool_use` block has a `toolset_name` of `"computer"` or `"browser"`. The `tool_result` answering that block has to repeat the same value, and the Claude API rejects a member result that leaves it out. Copy the value from the block you are answering. A result for a browser use member would look like this:

```json
{
  "type": "tool_result",
  "tool_use_id": "toolu_01",
  "toolset_name": "browser",
  "content": [{ "type": "text", "text": "Page loaded" }]
}
```